# Choosing `view=basic` or `view=full` in the memory store API on Amazon Bedrock

The memory store API, part of the Managed Agents beta on Amazon Bedrock, stores memories, which are text documents at paths inside a store. Its optional `view` query parameter decides whether a `memory` or `memory_version` in the response carries its `content`. The default depends on the operation:

| Operation | Default `view` |
|---|---|
| Retrieve | `full` |
| List | `basic` |
| Create | `basic` |
| Update | `basic` |

**You updated a memory and need no copy of the text.** Keep the default. The Update a Memory endpoint returns a `BetaManagedAgentsMemory` object, and under `view=basic` its `content` is `null`. That `null` reflects the view, not an emptied memory.

**You want the update's response to include the text.** Add `view=full` to the query string of the update request.

**You only need to know whether a memory changed.** `basic` is enough. The fields `content_size_bytes` and `content_sha256` are set on every `BetaManagedAgentsMemory`, whichever view is in use. Comparing them with values saved earlier reveals a change without fetching the content.

**You want to read one memory.** Retrieve it and leave `view` alone, since retrieve operations already default to `full`.

**You want the text of many memories.** A list call with `view=full` includes it, with one limit: under `full`, a list page holds at most 20 items. Reading 45 memories this way takes at least three pages.